**Worked example: logging an email thread with `crm-autopilot`**

This walkthrough applies the gotchas guidance of `crm-autopilot`, a skill in Anthropic's small-business plugin, to correspondence from a customer named Sarah Lin at Acme.

*Finding the contact.* The address appears as `Sarah.Lin@acme.com`. The skill's guidance states that HubSpot matches emails exactly when deduplicating, so a search in mixed case could miss an existing lowercase record and leave the owner with a silent duplicate. Claude is told to lowercase the address first and to state the creation before writing:

> Searched HubSpot for `sarah.lin@acme.com` (case-insensitive) — no match. Creating new contact: Sarah Lin (sarah.lin@acme.com). Announcing before write.

The announcement gives the owner a chance to catch a miss.

*Writing the activity.* A HubSpot activity is something the owner scans quickly, so the whole thread stays out of the body. The guidance's Good example reads:

> Sarah confirmed scope for Q2 expansion — 50 seats, USD 18K ACV, start date June 1. She'll send the signed SOW by Friday. No open questions.

Three sentences cover the decisions, the numbers and the next step.

*Handling a hint about the stage.* An Apr 18 email from Sarah says "we're moving forward with the Anthropic evaluation." Wording like this may refer to an evaluation or a procurement step and does not always mean closed-won. The owner knows things that the skill doesn't, and advancing the stage automatically is destructive to the pipeline. Claude should leave `dealstage`, the pipeline stage field, untouched, flag the email, report that the current stage is "Proposal Sent," and ask whether to advance it, adding: "I won't change stage without your explicit go-ahead."